A vice president at an advisory firm heard that Claude has ready-made tools for valuation models and peer tables, and he wants to know how his team can get them. The tools are Claude for Financial Services Skills, a set of six specialized Skills for financial analysis, research, and document creation, and access to them is limited. They are in research preview and available exclusively to Claude for Financial Services users who sign up on the waitlist. Anthropic reviews that list periodically and grants interested users access, so signing up is a request and the access comes after a review. His firm is on an Enterprise plan, which gives him a further step: Enterprise plan customers should contact their account manager to receive priority access.